Ten names do not exhaust the optional switches, or Cargo features, of Anthropic's beta Rust SDK for the Claude API. There are five for cloud platform clients (`bedrock`, `aws`, `vertex`, `google-cloud`, `foundry`), plus `admin`, `schemars`, `opentelemetry-0_33`, `test-util` and `native-tls`, and the `anthropic` crate has others too. To find the rest, open the docs.rs reference at https://docs.rs/anthropic.